**Which Claude artifact template fits the job?**

On Claude Team and Enterprise plans, users start an artifact from a template. Match the template to what the person needs to produce.

- **A presentation.** Slides starts a deck that the user can present, restyle with a design system, and export to PowerPoint.
- **A screen, a flow or a graphic.** Design lays these out as artboards, which the user can edit by hand.
- **A consistent look across work.** Design systems records colors, fonts and components once, and Claude applies them to new decks and designs.
- **A shared written document.** Docs starts a doc that the team reads, comments on and edits in place while Claude keeps it current.
- **Results from company data.** Data builds dashboards, data stories, narrated short videos and letters from a data warehouse or connected apps. Every chart shows its query and when it was last refreshed.
- **An animated video.** Motion (beta) turns the user's content into animated explainers, charts and walkthroughs and exports them as MP4 video. It exists on Team and Enterprise plans only.
- **A spreadsheet.** Sheets (beta) builds spreadsheets with Claude, with formulas across tabs, and lets people edit the same cells together.
- **Early thinking.** Whiteboards (beta) gives users a shared board for working through ideas with Claude.

If a template isn't offered, the plan default may explain it. Motion, Sheets, Whiteboards and Data are on by default on Team plans. On Enterprise plans, Motion is off by default, Sheets and Whiteboards stay off until an owner turns them on, and Data turns on by default on November 20, 2026, although an admin can turn it on sooner.